`storage_not_attachable` in a failed Claude Admin API attach means the customer-owned Amazon S3 bucket (Enterprise Frontier Safeguards, beta) isn't activated, or `external_storage_id` doesn't name External Storage, Anthropic's record of a bucket, in your organization. Activate the bucket or correct the ID, then resend. Contact your Anthropic account team if the `message` gives any other reason. Activation in Python:

```python
import anthropic

client = anthropic.Anthropic()

storage = client.beta.organization.external_storage.activate(
    "estrg_01SDCCSbTxrXDpWc1phhtcfK"
)

print(f"status: {storage.status.type}")
```

The status becomes `available` when every check passes.